**Q: I'm new to this. Our product runs on Claude, and my manager asked me to get our organization ready to offer Enterprise Frontier Safeguards to customers. What does that involve, and will I have to keep redoing it?**

You do it once. For a company that serves Claude to its own customers, organization setup for Enterprise Frontier Safeguards (EFS) covers three things: the terms, a bucket, and workspaces. Anthropic's guide "Set up your organization" covers this one-time work. EFS is in beta and is available under your agreement with Anthropic.

This path depends on serving Claude to customers. A company that doesn't do so follows "Set up Enterprise Frontier Safeguards on Claude Platform" instead, and one whose customer traffic runs on another platform starts from "EFS availability."